`limited` networking in Claude Managed Agents (beta) is an environment setting that restricts the hosts a sandbox can reach, and it applies to cloud environments. A self-hosted sandbox needs the equivalent traffic limits configured in your own firewall. Those firewall rules leave a gap: they do not limit the MCP servers that an agent declares. Review the declared servers, along with any MCP servers that your application sets for a session.